A Claude Code gateway, the proxy an organization runs in front of its model provider, handles every model request in three steps. First it authenticates the developer who sent the request. Next it applies the access and budget rules that the organization has configured. Finally it forwards the request to the provider, using the organization's credential.